"Which keys do I mint so the agent server can store passwords in AWS?" asks a developer at a parcel-locker network. Her locker-support agents run on a self-hosted Claude Managed Agents server, and she wants their vault credentials, the stored credentials that agents use, kept in AWS Secrets Manager.

The server authenticates to AWS the same way that it does for inference, so the work is one settings block and one policy. Add this to the settings file:

```yaml
secret_store:
  type: aws_secrets_manager
  region: us-east-1
  prefix: cma-server/prod/
```

The `prefix` is the name prefix reserved for the server's secrets. For access, open `iam/aws-secrets-manager-policy.json` in the release archive, replace its placeholders, and attach the policy to the identity that the server runs as. Run `cma-server validate-store` before the first start to test the result.